# Reference: project and skill capabilities in Claude Enterprise custom roles

On Claude Enterprise plans, a custom role is a set of permissions that determines which features members with the "Custom" role can access. Projects and skills each have several separate capabilities, which lets a role allow narrow sharing while withholding wide sharing.

## Projects

| Capability | What it allows |
|---|---|
| Share projects | Sharing projects with other users, groups, or the organization |
| Public projects | Sharing projects with everyone in the organization |
| Projects (beta) | Using the new version of projects, in which Claude coordinates work across threads |

Two cautions apply. Turning Share projects off does not change shares that already exist, so a project shared earlier stays shared. Also, the new version of projects (beta) can't be shared.

## Skills and plugins

| Capability | What it allows |
|---|---|
| Create skills | Creating or uploading custom skills |
| Share skills and plugins with org members | Sharing with specific people in the organization |
| Share skills and plugins with groups | Sharing with a group in the organization |
| Share skills with the full organization | Sharing skills with everyone in the organization at once |
| Skill and plugin security scanning | Running a scan on skills and plugins when they're uploaded, to catch possible security concerns |

Creation and sharing are distinct permissions, and the three sharing capabilities differ by audience: named people, a group, or everyone. The organization-wide one covers skills, whereas the member and group capabilities cover skills and plugins. A role for authors who distribute only within their team could combine Create skills, Share skills and plugins with groups, and the scanning capability.